Podcasters ask a hosting platform's assistant two kinds of questions: downloads for one episode, and trends over a back catalog of hundreds. The developer duplicated the stats tool under two names, one for quick answers and one for scripts.

One definition is enough. In the Claude API, `allowed_callers` is an array, so a single tool can name both callers:

```json
"allowed_callers": ["direct", "code_execution_20260120"]
```

`"direct"` lets the model call the tool in a `tool_use` block. `"code_execution_20260120"` lets code running in a `code_execution_20260120` or later sandbox call it, which is programmatic tool calling.

For a raw listener-log export meant for scripts alone, drop `"direct"`:

```json
"allowed_callers": ["code_execution_20260120"]
```

This form guides Claude to call the tool only from within code execution. A user-defined tool listing a code execution caller can't also set `strict: true`.